Should the preferred model go at the top of the backup list? A developer building a Python tool that explains car diagnostic codes wants `claude-opus-5-5` tried first and `claude-opus-4-8` tried only after a refusal, and he isn't sure where each name belongs.

The class he needs is `BetaRefusalFallbackMiddleware`, the Python SDK's implementation of client-side fallback, a beta feature that resends a refused request to another model. It takes a list of dicts, each with a `model` key. The first-choice model is named in the request itself, and the list holds the fallbacks.

```python
from anthropic import Anthropic, BetaRefusalFallbackMiddleware

client = Anthropic(
    middleware=[BetaRefusalFallbackMiddleware([{"model": "claude-opus-4-8"}])]
)

response = client.beta.messages.create(
    model="claude-opus-5-5",
    max_tokens=1024,
    messages=[{"role": "user", "content": "What can cause a cylinder misfire code?"}],
)
```

The call uses the beta Messages method, which the middleware handles.